# Worked Example: What `strategic-brief` Asks For on One Topic

In Anthropic's claude-cookbooks repository, the Claude Agent SDK chief of staff agent has a slash command named `strategic-brief`. It is a Markdown file whose YAML frontmatter, the metadata block at the top, carries `name` and `description` fields. The prompt body starts with this line:

```markdown
Create a strategic brief on: $ARGUMENTS
```

`$ARGUMENTS` is the placeholder for the brief's topic. Suppose the topic is a hypothetical one, opening a second office. The parts of the brief below show what the command would request for it.

**Executive Summary.** The command asks for a key recommendation of 1–2 sentences, here a short position on opening the office, along with the impact on critical metrics.

**Financial Analysis.** This part is produced via the `financial-analyst` subagent, a helper agent that Claude is told to coordinate with. For the office, it would cover the cost or investment required, the ROI (return on investment) and payback period, the impact on runway and burn rate, and the financial risks together with their mitigation.

**Talent Perspective.** A second subagent, `recruiter`, is assigned to this part.

**Strategic Recommendation.** Four items are requested: a recommended action plan for the office, success metrics, a timeline with milestones, and risk mitigation strategies.

**Alternative Options.** The command sets a minimum for this part:

```markdown
## Alternative Options
- At least 2 alternative approaches
- Pros/cons of each
```

A brief on the second office would therefore present two or more other approaches, each with its pros and cons.